Traces from a logistics firm's coding agent show long silent gaps. Each time Claude Fable 5.1, the lead agent, asks a helper agent to update a route-planning module, the tool call hangs until the helper is done, and nothing else happens during that stretch.

The cause is the tool that starts the subagent: it holds its response until the delegated work finishes, which forces the lead to stop and wait. For a Claude Fable 5.1 coding agent, that tool should return immediately, leaving the lead free to carry on with other work. The subagent's output then travels separately, in a later `user` message sent once it is ready. The firm should also add a separate tool that the lead can call to wait for a result. Some gaps will remain, because Claude Fable 5.1 still often waits.